**`navigate` in a custom Claude browser driver: what goes in, what comes out?**

For the browser toolset, in beta in the Python and TypeScript SDKs, `navigate` takes a `BetaBrowserNavigateInput` after the call context. That input has `url` and `tab_id`. The method returns a `BetaBrowserNavigateResult` with three fields: `url`, `status`, and `title`. In Python:

```python
def navigate(
    self, context: BetaToolsetCallContext, input: BetaBrowserNavigateInput
) -> BetaBrowserNavigateResult:
    page = self.backend.goto(input.url, input.tab_id)
    return BetaBrowserNavigateResult(
        url=page.url, status=page.status, title=page.title
    )
```

TypeScript returns a plain object, `{ url: page.url, status: page.status, title: page.title }`, from an async method typed `Promise<BetaBrowserNavigateResult>`. The `backend` object is your own wrapper around a browser automation library.